**Why user profile responses may not match the Java SDK types**

A user profile response comes back in an older format, one that the Anthropic Java SDK's beta types do not describe, when the request passes `user-profiles-2026-08-18` or `user-profiles-2026-09-04` as its beta value. This has been so since 2026-12-07, when those types were aligned with the generally available resource and extended with `policy_attestations`. No beta value was sent by default from then on, and the enrollment URL method remained. These changes to the beta user profiles resource came in version 3.18.0.